**In Claude's connector sign-up flow, who makes the first call, and what is it asking for?**

Claude makes it. After the person chooses an option in Claude's dialog box (**Continue with Claude** or **Use a different login**), Claude sends a request to your authorization server. That request asks for access to the person's account with you. It is the outer of two requests: your own sign-in request to `auth.claude.com`, which asks who the person is, happens inside it.

Where the person started makes no difference to what you receive. Whether they found your connector in the Connectors Directory or through a chat suggestion, every place that displays the dialog box sends the same request, so one implementation handles all of them. Signing in with Claude is in beta, and its endpoints, parameters and behavior can change.